**Saved logins: how the password is entered**

Saved logins for Claude's browser tasks, a beta feature announced on Dec 18, 2026, let Claude's cloud browser sign in to a site with a login that the user stored earlier. According to Anthropic's Claude changelog, the browser is what enters the user's password during that sign-in. The password fields on the page are hidden from Claude.